**Q: I keep seeing "Google Analytics Skills by PaidSync.ai" mentioned. What is it, and what does it cover?**

Google Analytics Skills by PaidSync.ai is a plugin listed in the Claude marketplace. It provides skills for Google Analytics 4 (GA4), and its listing names six kinds of work: property audits, key events checks, traffic drop diagnosis, paid traffic quality, results recaps, and tracking fixes. The tracking fixes apply to key events, custom dimensions, data retention and the Google Ads link. In practice, most of the plugin is about examining and reporting on a GA4 property, while the tracking fix work is about correcting setup problems that an audit finds.